**Look for a `tool_use` block before keeping cut-off output**

An executor model paired with the advisor tool (beta, Claude Messages API) runs out of output tokens halfway through a tool call. Since the partial turn contains a `tool_use` block, the fix is to drop it from `messages` and repeat the request with a larger `max_tokens`. Had the cutoff come in a turn without any `tool_use` block, retaining it and adding a fresh user message to continue would also work. Leaving the incomplete assistant turn as the last message and sending it again fails on Claude 4.6 and later models, which reject that shape, known as prefill.